A paint-swatch catalog asks Claude for "field: value" lines with source passages attached. The developer assumed that every piece of the reply would be a complete line, and the importer breaks when a piece holds just a label.

With citations in the Claude API, the `content` array can alternate between uncited and cited text blocks. For the document "The grass is green. The sky is blue.", the start looks like this (citation details shortened):

```text
{"type": "text", "text": "grass_color: "}
{"type": "text", "text": "green", "citations": [...]}
{"type": "text", "text": "\nsky_color: "}
```

The label sits in a block without citations, the value in a block with them, and the newline opens the next label's block. That split isn't fixed: a cited block can contain only a value or a whole line. The importer must accept both shapes instead of equating blocks with lines.